**Could someone show me the raw HTTP request for Access Transparency events on Claude Platform on AWS? I'm building it by hand.**

Send a `GET` over HTTPS and sign it with your AWS credentials. Before signing, it looks like this:

```
GET /v1/compliance/activities?activity_types%5B%5D=anthropic_access
Host: aws-external-anthropic.{region}.api.aws
anthropic-version: 2023-06-01
```

Substitute the region of one of your workspaces for `{region}`. The path is your Compliance API Activity Feed. The query string is optional, and including it limits the response to `anthropic_access` events, which record someone at Anthropic viewing your data. Leave `%5B%5D` exactly as written: if the brackets aren't encoded, the signature won't match. Your IAM principal also needs the `aws-external-anthropic:ListComplianceActivities` action.